A tutor reviewing last night's study group sees the same student listed more than once in the attendance list. He wants a head count of distinct people and a figure for how long each entry stayed. The per-meeting metrics example in the Zoom plugin's usage-reporting guide, part of Anthropic's knowledge-work-plugins repository, computes both from Zoom's participant report:

```javascript
const uniqueParticipants = new Set(participants.map(p => p.user_email || p.name));

const durations = participants.map(p => {
  const join = new Date(p.join_time);
  const leave = new Date(p.leave_time);
  return (leave - join) / 1000 / 60; // minutes
});
```

A JavaScript Set keeps each value once, so its `size` gives the unique count. The key is `user_email`, and `name` stands in when the email is missing. Attendance is `leave_time` minus `join_time`, converted to minutes.